A person writing a prompt for Claude has two goals to balance: Claude should be able to tell what is relevant to the work, and the answer should not be biased by excess detail. Striking that balance takes judgment, which gets better over time. The guideline that covers it, taught in the Claude Academy course AI Fluency for Scientists (beta), is to supply the smallest amount of context that lets Claude do the task well.